No added delay is acceptable when a TLS-intercepting forward proxy relays binary messages, pings, and pongs for a Claude Enterprise MCP tunnel client, if you chose to inspect all connections. That proxy also has to accept binary messages as large as 128 KiB, leave the `X-Relay-*` and `Authorization` headers as sent, and let the HTTP/1.1 WebSocket upgrade through. These rules apply to the tunnel client's hostnames, `maple.relay.anthropic.com` and `elm.relay.anthropic.com`.